SPIFFE ID templates belong to node groups in Idira Secure Workload Access (SWA). Filling one in produces the ID that a Claude federation rule matches. The defaults differ by platform:

```text
Unix hosts: spiffe://<trust-domain>/<node-group>/workload/<identifier>
Kubernetes: spiffe://<trust-domain>/<node-group>/ns/<namespace>/sa/<service-account>
```

Two situations count as special cases that deserve review before you follow the standard Workload Identity Federation setup: a custom template, and SPIFFE IDs that include a pod name or a container name.